To see how many people are in a Zoom meeting and which event arrived last, a client of the Zoom plugin's meeting dashboard example (`anthropics/knowledge-work-plugins`) reads `participants_in_meeting` and `last_event`. The same JSON reply carries `total_participants`, `events_count`, `id`, `topic` and `status`, which shows `'scheduled'` when no status has been set. An unknown meeting ID produces a 404 reading "Meeting not tracked". All of this is served by `GET /api/meetings/:meetingId/status`.

```javascript
app.get('/api/meetings/:meetingId/status', (req, res) => {
  const meeting = meetings.get(req.params.meetingId);
  
  if (!meeting) {
    return res.status(404).json({ error: 'Meeting not tracked' });
  }
  // ...
});
```